**When to gate against a no-change control**

A no-change control scores the Claude-powered app without the candidate edit, alongside the candidate itself. Eval hill-climbing calls for one whenever time or an environment change stands between the baseline run and the current round. The decision to keep or revert the edit is then made against the control's score instead of the old baseline number. Identical code commonly drifts by a few points from one measurement day to another, which makes a stale baseline an unreliable yardstick.